A team lead at a small web agency reviews every new dependency before it enters a client project. A junior developer has asked to add Claude to a PHP storefront, and the lead wants to know the exact package name to approve and where to read the code behind it.

The library in question is the Anthropic SDK for PHP, which connects PHP applications to the Claude API. It is published on Packagist under the name `anthropic-ai/sdk`, while its source code is kept in the repository `anthropics/anthropic-sdk-php`. The two names differ, so the lead notes both: the repository name is for reading the code, and the package name is what Composer needs.

```sh
composer require "anthropic-ai/sdk:^1.25.0"
```

The vendor part of the package name is `anthropic-ai`, whereas the repository owner is `anthropics`.